**My understanding is that the training skill in the Hugging Face Skills plugin only handles SFT. Am I stuck if I want DPO?**

No, the skill goes further than SFT. In Hugging Face Skills, a plugin in the Claude plugin marketplace, the model training skill covers four methods: SFT, DPO, GRPO, and Reward Modeling. DPO is therefore on the list, as are GRPO and Reward Modeling. SFT is the method that appears in the listing's sample training prompt, "Train a model on my dataset using SFT". According to the listing, language models are trained and fine-tuned using TRL with cloud GPU infrastructure, and the `/hugging-face-model-trainer` command fine-tunes LLMs (large language models) on cloud GPUs.